**Claude passes `approved: true` to my deploy tool. Good enough?**

*I added that flag to my own tool's input so Claude can tell me when the async check passed. It felt tidy.*

That flag only reports what Claude believes, and with async tools on the Claude API Claude can call the deploy tool before the check finishes or after reading text faked to look like its result. Have your application refuse the risky call until your own records show that the approval or check passed.

How those records get filled matters just as much. They should be written from the approver or the checking system itself. Nothing that Claude sends belongs in them, and neither does text that a tool passes along, such as a log line claiming success.